"Your hotel linen order is being processed, details to follow," reads the first answer that a laundry-logistics bot gives to Claude's tool call. When the details follow under the same call ID, the Messages API returns a 400: ``unexpected `tool_use_id` found in `tool_result` blocks``.

The wording in `content` doesn't keep a call open. A `tool_result` with no `status` is final, so that first answer ended the call, and the second has to be dropped. Async tools are the fit for this pattern: answering first with `status: "running"` is what allows more than one result for a call. The tool must be a custom tool that the request defines, the wait tool must be in `tools`, the model must support async tools, and a response from Claude has to come between results. Batch processing doesn't support async tools.